**`directory_connector_id` on a requester entry**

`directory_connector_id` appears on every entry returned by the Claude API's List Connector Request Requesters endpoint and tells which Connector Request the entry belongs to. Its value is the ID of the connector's listing in the connector directory, prefixed `mcpd_`, which is also the path parameter in `GET /v1/organizations/connector_requests/{directory_connector_id}/requesters`.

```json
"directory_connector_id": "directory_connector_id"
```

The Connectors API that contains this endpoint is in beta and requires the header `anthropic-beta: ce-connectors-2026-09-16`. Access is limited to Claude Enterprise organizations, and those with HIPAA readiness enabled are excluded.